The Component View (React) example is a file in the Zoom plugin, which sits in the partner-built section of Anthropic's knowledge-work-plugins GitHub repository. Found at `partner-built/zoom-plugin/skills/meeting-sdk/web/examples/component-view-react.md`, it belongs to the plugin's material on the Zoom Meeting SDK for Web. The example describes itself as a minimal "get it to join" shape for Component View in a React app, and it says it should serve as a starting point before a developer adds more layout, state and event handling.